**Question:** The previous team picked Claude Sonnet 4.5 for our coding agent in early October 2025 and left no rationale. What would they have been going on?

**Answer:** I can't speak for them, but the launch description fits their use case closely. Claude Sonnet 4.5 launched on September 29, 2025, and Anthropic described it as its best model for complex agents and coding, with the highest intelligence across most tasks. A coding agent matches both of the named strengths. That description belongs to its date, and newer models followed: Claude Opus 4.5 launched on November 24, 2025, Claude Opus 4.6 on February 5, 2026, and Claude Sonnet 4.6 on February 17, 2026.